**Length and content of a tag value**

A value for a project tag (beta, Claude Admin API) runs from 1 to 256 characters. Spaces and commas are allowed in it. The following are not:

* whitespace at the start or the end
* the prefix `anthropic:`, in any letter case
* tabs, line breaks and other control characters
* invisible characters, such as zero-width spaces or the joiners inside combined emoji